Blank cells in a "performed by" column led an intern at an agricultural cooperative to file a bug against the team's Claude event viewer. The affected rows had no email address, no employee name, and no key.

Two actor types in the Compliance API Activity Feed can explain such rows, and neither is a data error.

`anthropic_actor` means Anthropic acted on the organization, for example through internal tooling. It has an `email_address` field so that its shape is consistent with `user_actor`, but the value is always `null`, since Anthropic operators are not represented by individual email.

`system_actor` means automated background processing by Anthropic systems, running without a user or customer credential. Its `service` field names the automated process when that is known and can be `null`.

The viewer can print "Anthropic" for the first type, and for the second show `service` or a generic "automated process" label.